**Unreliable clicking and typing on macOS 27.3 or later**

If Claude Desktop's computer use feature can't click or type reliably on macOS 27.3 or later, check whether **Choose Apps** was selected when Accessibility was granted, because that choice has this effect. Access is chosen when Claude is added to the list, so remove the existing Claude entry under **System Settings > Privacy & Security > System & App Protection Override** and add it again with **+**. This time click **Override System Protections**. Be aware that this choice gives the Claude app control over the entire Mac.